A developer named Tomás maintains a warehouse stock dashboard that renders inside Claude conversations. A tester opens the dashboard twice, scrolls up, and clicks a button on the earlier one. Tomás had assumed only the latest dashboard could still talk to the conversation, yet the old one sends its data too.

The dashboard is an MCP App widget, and each live copy of an MCP App widget acts independently. Every copy can send messages, and every copy can send model-context updates. A model-context update is data that a widget makes available for Claude to read through a tool call; it is not delivered with the user's message.

Since the dashboard represents one piece of state, Tomás should use instance supersession: a copy that learns a newer sibling exists marks itself superseded and short-circuits all calls that mutate model context or inject messages.